An export script written by Priya, a data engineer at a recipe website, was meant to copy every saved cooking note, with its text, out of a store. After she asked the listing call to include the text, each response came back with no more than 20 notes, and she wondered whether the rest had been lost.

That ceiling is part of how the Claude API's beta memory endpoints treat the `view` query parameter. List operations default to `view=basic`, which leaves `content` as `null`. Setting `view=full` includes each memory's `content`, and in that mode a list operation returns at most 20 items per page.

Priya's script therefore has to work through the results page by page, expecting 20 or fewer memories each time. For a single known memory, Retrieve a Memory returns the content by default.